**Uncapping a session permanently**

When a Claude Managed Agents (beta) session should finish its task regardless of cost, its budget can be taken off altogether. Whatever the cap had paused starts again, and listeners receive `session.updated` showing a `null` budget. Decide carefully: removal is one-way for that session, so anyone who may want a limit later should set a different `max_list_cost` and leave the budget in place. The update that removes it sends `"budget": null`, shown here in Python.

```python
client.beta.sessions.update(session.id, budget=None)
```